Deletion protection on the `anthropic_beta_claude_tag_slack_channel` Terraform resource makes removing a Slack channel from Claude Tag a two-apply job. The first `terraform apply` turns protection off with `deletion_protection = false` and usually turns Claude off with `enabled = false`; with a restricted compliance configuration, `enabled` stays unchanged. After that, delete the resource block and run `terraform apply` a second time, which destroys the resource. The resource comes from Anthropic's Terraform provider and calls the beta Claude Tag API, available to Claude Enterprise organizations only.